When a Claude model accepts both adaptive thinking and a fixed thinking budget, choose adaptive thinking and adjust effort to control how deeply it reasons and what it costs. A fixed budget is justified only if the model rejects adaptive thinking, or if you are keeping budget-setting code running until migration. That budget-based option, `thinking.type: "enabled"` with `budget_tokens`, is extended thinking, which Claude Platform has deprecated.